**Calling the unpause route with the server API key**

`POST /v1/agents/{agent_id}/unpause` ends a pause on a self-hosted Claude Managed Agents server and responds with the agent, whose `status.type` is now `active`. It needs the beta header shown here:

```bash
curl "$ANTHROPIC_BASE_URL/v1/agents/agent_local_011CYm1BLqPXpQRk5khsSXrs/unpause" \
  -sS \
  --fail-with-body \
  -X POST \
  -H "x-api-key: $ANTHROPIC_API_KEY" \
  -H "anthropic-version: 2026-10-21" \
  -H "anthropic-beta: managed-agents-2026-04-01"
```

`$ANTHROPIC_BASE_URL` is your server's address, and `x-api-key` carries the server API key. Hold the request until `status.type` reads `paused`. Sent sooner, it can let a worker run an open tool call without any message from your client, or let the agent answer an earlier message.